**Questions and Answers on the `checkly` Skill**

*Where does the `checkly` skill come from?*
It is part of Checkly, a plugin with a listing in the Claude marketplace. The listing's address is claude.com/marketplace/plugins/checkly. According to that page, the plugin gives AI coding agents Checkly skills so that monitoring checks can be created, tested and managed with them.

*What is the skill for?*
Its description opens with the sentence "Set up, create, test and manage monitoring checks using the Checkly CLI." That names four jobs, from initial setup through ongoing management, and one tool for doing them, the Checkly command-line interface.

*When is it meant to be used?*
The description ties the skill to the type of check at hand. Three of the named types are called monitors: URL Monitors, ICMP Monitors and Heartbeat Monitors. Two are called checks: API Checks and Browser Checks. Playwright Check Suites are named as well. The description goes on beyond these six, so they are examples of what the skill covers and not its full range.

*What would a fitting request look like?*
A developer who asks a coding agent to create a URL Monitor and then test it is asking for two of the four jobs, on one of the named check types. A request to manage existing Heartbeat Monitors also matches, as does one to set up API Checks. In each case the skill's stated route is the Checkly CLI.